Students on older laptops report that a chemistry homework helper feels sluggish while an explanation is being written. The page rewrites its answer element for each tiny fragment that Claude streams.

Claude API streams deliver a `content_block_delta` event for each token or chunk, so rendering on every one can cause excessive updates to the DOM, the browser's page structure. The suggested remedy for web UIs is to consider buffering a few tokens before rendering. With the TypeScript SDK's `text` event, which supplies just the new fragment:

```typescript
let pending: string[] = [];
const flush = () => {
  answerEl.append(pending.join(""));
  pending = [];
};

stream.on("text", (delta) => {
  pending.push(delta);
  if (pending.length >= 5) flush();
});

await stream.finalMessage();
flush();
```

The batch size of five is this app's own choice. The last `flush()` renders whatever was still waiting when the reply completed.